To upload just the newest message on a second turn, a Python client tells the Claude API which stored response it is building on. In message threads (beta), the opening request sends everything with `thread={"type": "create"}`, and the follow-up names that response in `previous_message_id`. The follow-up omits `system` and `tools` because the thread retains them.

```python
client = anthropic.Anthropic()

first = client.beta.messages.create(
    model="claude-opus-5-6",
    max_tokens=1024,
    system="You answer questions about a recipe app.",
    messages=[{"role": "user", "content": "Can I save a recipe?"}],
    thread={"type": "create"},
    betas=["message-threads-2026-08-12"],
)

second = client.beta.messages.create(
    model="claude-opus-5-6",
    max_tokens=1024,
    messages=[{"role": "user", "content": "And can I share it?"}],
    thread={"type": "continue", "previous_message_id": first.id},
    betas=["message-threads-2026-08-12"],
)
```